One renewal duty is identical for every MCP tunnel install in Claude Enterprise, no matter how its certificates are handled: replacing the connect token before it expires. To learn the deadline, an Owner opens the tunnel's page under **Organization settings > Tunnels** in claude.ai. Choosing a setup token, your own certificate authority, or your own server certificate changes neither where this date appears nor what to do about it.